The `tres-erp-rule-suggestions` skill in the TRES Finance plugin for Claude Code has a set response for when the chart of accounts (CoA) structure conflicts with the cost basis mode (`by_wallet` or `by_asset`). Claude presents three options. The first keeps the current mode and uses non-standard conditions, which works but is misaligned. The second keeps the mode and creates new matching accounts, which is standard but requires CoA changes. The third changes the cost basis strategy to match the existing CoA, giving the cleanest alignment with no CoA changes.